**Q: To keep my setup code tidy, I grab the media stream right after creating the Zoom Video SDK client and join the session later. That's fine, isn't it?**

No. In the Zoom Video SDK for Web, you must never call `getMediaStream()` before `join()` completes, because the media stream is only available after the join. The architecture guide in the partner-built Zoom plugin for Claude labels this "THE #1 MISTAKE" and says an early call leaves the stream undefined.

```javascript
// WRONG - stream will be undefined!
const stream = client.getMediaStream();
await client.join(...);

// CORRECT - get stream after join
await client.join(...);
const stream = client.getMediaStream();
```

The client is a singleton, so calling `ZoomVideo.createClient()` several times returns the same instance. The stream is obtained from that client.